**The quickest sign that a test customer was charged**

To see a Linked billing (beta) charge soon after a Claude API request, look at this month's spend against the cap, which the customer's organization sees within about a minute. The month's cost and usage figures lag behind, updating only every few hours, so a delay there is expected. Both are on the customer's Linked platforms page in the Claude Console (`https://platform.claude.com/keys/linked-platforms`), and viewing it takes the Admin or Billing role in that organization.